`EnvironmentID` and `Title` accompany `Agent` in `anthropic.BetaSessionNewParams`, the Go SDK struct for starting a Claude Managed Agents session. `EnvironmentID` takes the ID of an environment that already exists, as an unwrapped string, for example `environment.ID` from `client.Beta.Environments.New`. `Title` labels the session and, unlike the environment ID, is passed through `anthropic.String`.

```go
session, err := client.Beta.Sessions.New(ctx, anthropic.BetaSessionNewParams{
    Agent:         anthropic.BetaSessionNewParamsAgentUnion{OfString: anthropic.String(agent.ID)},
    EnvironmentID: environment.ID,
    Title:         anthropic.String("Quickstart session"),
})
```